A row like `code-improver(Suggest code improvements)` in a Claude Code transcript means that Claude has passed a task to another assistant: the part before the parentheses is a custom subagent's name, and the part inside is a brief description of the task. You trigger this delegation by naming the subagent in your request, as in "Use the code-improver agent to suggest improvements in this project". Should Claude fail to locate a subagent you just created, the fix is to restart Claude Code and repeat the request.